**Some of my Claude calls run fast and others drop back to standard speed after a rate limit error. Does zero data retention flip on and off along with that?**

It doesn't. Zero data retention (ZDR) applies regardless of the speed setting, so a request that carries `speed: "fast"` and the retry that omits it stand on the same footing. The reason is that fast mode, Claude's higher output speed option, is the same Messages API endpoint running with faster inference.

The model does matter, though: restrictions on fast mode's ZDR eligibility apply to Covered Models. Your fallback has a separate side effect too. Requests at different speeds do not share cached prefixes, so moving from fast to standard speed causes a prompt cache miss.